**Decision Guide: Planning a Multi-Day Trip with the Civitatis Plugin**

Travelers using Claude can add Civitatis, a marketplace plugin for discovering and booking guided tours, day trips and activities in destinations around the world. For a trip lasting several days, the plugin can produce a day-by-day itinerary, and it offers two ways to get one.

*If you have not picked any tours yet,* ask for a day-by-day itinerary and let the plugin build it automatically. It assembles the plan from the destination's top activities.

*If you have already found tours you want,* use the customized route. The Civitatis plugin lets you shape the itinerary with those specific tours, so the plan reflects your own choices.

Whichever route you take, dates and times still matter. The plugin can check live availability for an activity by date and time slot, and the results include options for adults and children. A family traveling with children can therefore look up a planned activity for a given day and see which options exist for each member of the group.

On the question of where the plugin's information comes from, its Claude marketplace listing says it is built on Civitatis's real-time inventory and pricing. The same listing describes Civitatis as one of the leading online marketplaces for tours and activities, with destinations across Europe, the Americas and beyond.